`analyze-poptin-campaign-performance` is one of the 14 skills in Email Campaigns - Automations.app, a Claude marketplace plugin for email campaigns in Poptin. The skill compares campaign metrics of five kinds: opens, clicks, delivery, bounce and opt-out. Its description also says that the comparison includes link breakdowns and engagement timing, in addition to those five metrics.